**I've shipped a few Zoom integrations but never AI summaries. What does the setup code look like on Windows?**

The partner-built Zoom plugin in Anthropic's knowledge-work-plugins repository has a complete example for Smart Summary, Zoom's AI-generated meeting summary, in the Meeting SDK for Windows. It is a `SmartSummaryManager` class. Its `Initialize(IMeetingService*)` method gets the controller with `GetMeetingAICompanionController()` and the helper with `GetMeetingAICompanionSmartSummaryHelper()`, and it returns false if either is null. It then uses `SetEvent` to register `m_handler`, whose class implements `IMeetingAICompanionSmartSummaryHelperEvent`.

```cpp
bool Initialize(IMeetingService* meetingService) {
    m_aiCtrl = meetingService->GetMeetingAICompanionController();
    if (!m_aiCtrl) return false;

    m_summaryHelper = m_aiCtrl->GetMeetingAICompanionSmartSummaryHelper();
    if (!m_summaryHelper) return false;

    m_handler.m_manager = this;
    m_summaryHelper->SetEvent(&m_handler);
    return true;
}
```